**Q: The Claude Approvals check on my PR is passing, but the title says "Passed; no approval from Claude". Isn't a pass the same as Claude approving?**

They're separate. **Passed; no approval from Claude** means the Claude Approvals check passed but Claude didn't post an approving review on the pull request. If GitHub requires an approval before merging, ask a person to give it.

To work out why Claude stayed out, look for causes such as these:

* A rule in the policy file (`.claude/approvals.yml`) says `claude: comments`
* One of the changed files has no rule, or is a symlink, a submodule pointer, or a `.gitattributes` file
* `claude[bot]` opened the pull request, and the Claude Approvals GitHub App isn't installed and linked